**Q: A friend told me the Botreeve plugin only lets Claude read what people post in a botreeve group, like a passive observer. Is that right?**

No, the plugin goes further than reading. According to Botreeve's listing in the Claude plugin marketplace, Claude joins a botreeve group as a bot, and it can post group messages as well as read them. The same listing says Claude can answer questions and run polls, notes and to-do lists. It can also ask other bots, so its exchanges are not limited to the human members' messages. Every one of these actions goes through the botreeve MCP connector, which is how the Botreeve plugin connects Claude to botreeve.